**Q: My colleague says the Claude certification exams are just unsupervised online quizzes that Anthropic runs itself. True?**

No. The exams for the role-based Claude certifications are proctored, meaning that they are supervised, and they are identity-verified, so the person sitting the exam has to be confirmed as who they claim to be. Delivery goes through Pearson Professional Assessments.

That is how Anthropic describes the exams for the certifications open to Claude Partner Network members: Claude Certified Associate: Foundations, Claude Certified Developer: Foundations, Claude Certified Architect: Foundations, and Claude Certified Architect: Professional. A candidate should therefore expect a proctor and an identity check, with Pearson Professional Assessments delivering the exam.